**Unattended rounds that hang on a prompt**

A round left to run on its own can stall if a permission prompt appears and no one is there to answer it. The `/claude-api hillclimb` workflow for Claude-powered apps handles this ahead of time, before any unattended round has started. The user sees precisely which command runs the eval and grants it standing approval, which takes the form of a session allowlist entry for that exact runner command.